**Q: Sonnet 5.5 to 5.6 looks like a tiny bump. Can we flip all of our high-volume Claude API traffic in one deploy?**

A: Shift it in stages. Claude Sonnet 5.5 does need fewer migration steps than any other starting model, and the price per token is the same on Claude Sonnet 5.6. One step is specific to it, though: move heavy traffic gradually on the Claude API.

Fewer steps doesn't mean none. On Claude Sonnet 5.6, thinking can't be disabled, edits to earlier turns return errors by default, and the default effort drops from `high` to `medium`. Test your Messages API code in a development environment before the first share of production traffic moves.